Agents and environments for Claude Managed Agents (beta) can be written down as files and committed to version control, and that is the approach Anthropic recommends for provisioning them. A Java application in this arrangement works with sessions using the stored agent ID, while the definitions live in the repository. Getting those files synced to the platform is the task of one Anthropic CLI command, `ant apply`.